**Q: We use both the Messages API and Managed Agents. Is an uploaded file attached the same way in each?**

No, usage of the Claude Files API differs by product. In the Messages API, you put the file's `file_id` (the ID returned at upload) in a content block of type `document`, `image`, or `container_upload`. A PDF, for example, goes in a `document` block:

```json
{
  "type": "document",
  "source": {
    "type": "file",
    "file_id": "file_011CNha8iCJcU1wXNR6q4V8w"
  }
}
```

Managed Agents offers two routes of its own. You can mount files in the session's sandbox, or you can refer to a `file_id` in a `user.message` event.